**A connector drops, returns, and describes its tools differently**

Rewriting the `tools` array after a reconnect changes something already sent, which invalidates thinking on Claude models with preserved thinking, such as Claude Fable 5.2. The beta `mid-conversation-tool-changes-2026-07-01` offers no natural append-only route for this, or for a same-name tool with new description text, because its `tool_addition` only references a tool. Sending the changed definition by value solves the problem, and that requires the `inline-tools-2026-09-15` beta where it is offered.